An organization that wants to decide Claude Code settings for its people has several common delivery routes. It can use MDM or OS-level policies, or place a `managed-settings.json` file in a system directory. It can have Claude Code fetch server-managed settings from a self-hosted Claude apps gateway or the claude.ai admin console. A host application that embeds Claude Code, Claude Desktop for example, can pass policy with the SDK option `managedSettings`. Settings delivered by any of these routes are called managed settings.